If a worker process stops before it cleans up, memory files from the session it served are still sitting in the sandbox. Normally a self-hosted Claude Managed Agents worker (beta) removes them once it is done with the session, but an exit that skips teardown leaves them behind. The developer handles three related duties: clearing stale copies, keeping sessions on a common filesystem apart, and controlling access to the directory in question, `/mnt/memory/`.